**Q: A department has been running an AI tool for a while and only now asked whether it's allowed. How does the ai-governance-legal plugin treat that?**

Its use-case-triage skill, in Anthropic's claude-for-legal repository, calls this "we're already doing this" triage, or retroactive triage, because the use case is already deployed. Claude is told to say so plainly. Before classifying from scratch, it is to search the use case registry, the company's record of AI use case decisions, for an existing entry that covers the deployed version. The skill's scripted message states its position on unassessed deployments: "If this is already running without an assessment, that's a gap to document, not to wave through." Claude then runs the normal triage and gives the classification.